Each of three web fetch features is tied to a newer tool version: `web_fetch_20260209` offers dynamic filtering, which cuts tokens by having Claude filter fetched content with code; `web_fetch_20260309` offers dynamic filtering and cache bypass; and `web_fetch_20260318` adds response inclusion control for agentic workflows. A deployment that supports only the basic `web_fetch_20250910` has none of the three. On Microsoft Foundry, that describes deployments hosted on Azure, while those hosted on Anthropic support all versions.